A consultant with back-to-back calls keeps joining meetings without having read the material, and last month she missed that one call overlapped her ride to a flight. Claude Duet, Anthropic's proactive agent for work, addresses both problems with a short brief that it sends every morning. The brief may include priorities, overnight updates, and prep for the day's meetings. Examples of that prep are the proposal she is meant to read, who will be on her calls, and a recap of the latest discussions. Claude Duet flags calendar conflicts ahead of time, such as a meeting scheduled over a trip to the airport, and offers to make adjustments. As the day goes on, it tells her what is urgent and what can wait.